**Asset uploads through Claude Code's Artifact tool max out at 20 MiB per file, don't they? I've got a 25 MiB file and was about to shrink it.**

The 20 MiB figure is the old limit. Claude Code 2.1.333 improved Artifact tool asset uploads to accept files of up to 32 MiB, up from 20 MiB. Your 25 MiB file is over the earlier ceiling and under the new one, so on 2.1.333 its size is within what the upload accepts and you don't need to shrink it. A file larger than 32 MiB is still beyond the limit that this release set.